**Q: How locked in are we once we connect our own bucket to Enterprise Frontier Safeguards? Could we swap it, drop it, or share it between two Anthropic organizations?**

Customer-owned storage for Enterprise Frontier Safeguards (EFS, in beta) on Claude Platform on AWS is partly reversible. You can change to another bucket. You can also stop using your bucket, but doing so takes the workspace off EFS.

One effect may outlast the bucket: using customer-owned storage can permanently turn on Access Transparency, which records Anthropic personnel access to the data it covers.

On sharing, plan for each bucket to serve a single Anthropic organization only.